Whether to resend an authorization code after a failed Linked billing exchange depends on how it failed. After a timeout from `auth.claude.com`, submit the identical code once more. After an exchange that carried the wrong redirect URI or the wrong verifier, the code is spent and a fresh customer approval is needed. Those two mistakes are reported as `invalid_grant`, the same error you get for a code that expired or had been used before. Linked billing is part of the Claude Platform OAuth beta.